Marco heard about a plugin during a stand-up call and typed its name from memory. Claude Code replied `Plugin "<name>" not found in marketplace "<marketplace>"` and added nothing else, with no suggestion that his local copy was out of date or couldn't be refreshed. He had already added the marketplace, which is the catalog Claude Code installs plugins from, so he started trying spellings one after another.

When this message arrives without a refresh hint, the plugin name is the likeliest problem, and Claude Code can show the exact name. In a session, he types:

```text
/plugin
```

The interactive panel opens. He goes to **Discover**, finds the plugin in the list, copies its name, and uses it in the install:

```text
/plugin install <name>@<marketplace>
```